The `/init` command in Claude Code tells Claude to scan a project's entire codebase. During the scan, Claude works out the project's structure, dependencies, coding style and architecture, then writes a summary of what it learned into a special file named CLAUDE.md. Running `/init` is the first thing to do when starting to use Claude Code on a project.

```
/init
```